**Deprecation date for separate chat and Cowork: effect on role capabilities**

The deprecation date for the separate chat and Cowork experience, if a Claude Enterprise organization has one, appears in the email sent to the organization's admins. After that date, Cowork, Cowork in the cloud, and Chat and Cowork unified are no longer separate role capabilities. Custom role members who have Chat in any of their roles will have unified Claude, including its agentic capabilities. This holds even if "Chat and Cowork unified" or "Code execution and file creation" was turned off for them.